**Printing an inventory of a memory store in Python**

*What's the right loop for dumping paths, sizes and hashes from a Managed Agents memory store?*

Iterate over `memories.list` and branch on each entry's `type`, because Claude Managed Agents memory stores (public beta) return both files and directory-like nodes. This Python SDK loop scopes the listing to the root:

```python
for m in client.beta.memory_stores.memories.list(store.id, path_prefix="/"):
    if m.type == "memory":
        print(f"{m.path}  ({m.content_size_bytes} bytes, sha={m.content_sha256[:8]})")
    else:  # "memory_prefix"
        print(f"{m.path}/")
```

When `m.type` is `"memory"`, you can read `m.path`, `m.content_size_bytes` and `m.content_sha256`. Any other entry is a `"memory_prefix"`, which offers only `m.path`, so the size and hash lookups belong inside the first branch.